**Q: Can I give my TypeScript agent a backup model in case the main one fails? More than one would be ideal. Do I pass an array?**

You can name several, but not as an array. The TypeScript Agent SDK's `fallbackModel` option for `query()` is a string that names the model to use if the primary model fails, and it accepts a comma-separated list. Its default is `undefined`.

With two model names held in your own variables, join them into one string:

```typescript
import { query } from "@anthropic-ai/claude-agent-sdk";

for await (const message of query({
  prompt: "Hello",
  options: { fallbackModel: `${firstBackup},${secondBackup}` },
})) {
  console.log(message);
}
```

A single name works too. Fallback model chains have a defined order and a cap, so don't plan on an unlimited list.